Default thinking retention, the behavior that applies when thinking is on and `clear_thinking` is not configured, varies by Claude model and affects the cache of the beta advisor tool on the Claude API. All thinking turns are kept by Claude Opus 4.5 and later Opus models, Claude Sonnet 4.6 and later Sonnet models, Claude Haiku 5.5, and Claude Fable and Claude Mythos models. Earlier Opus and Sonnet models, and Haiku models through Claude Haiku 4.5, default to `keep: {type: "thinking_turns", value: 1}`. That value shifts the transcript the advisor model reads, so the tool's `caching` misses. `keep: "all"` avoids it.